`/v1/sessions/{session_id}/events/stream` is the primary thread of a Claude Managed Agents (beta) multiagent session, and it carries the requests that subagents make of your client. A tool permission request, or a custom tool call that awaits a result, is cross-posted to it along with a `session_thread_id` that identifies the thread it came from. Answer a permission request with `user.tool_confirmation` and a custom tool call with `user.custom_tool_result`. The server then routes your answer to the right thread automatically.